Every search comes back without results, and no fetch ever delivers a page. On Claude Managed Agents, that pattern is expected when the environment's policy is `limited` (deny by default) and no host has been listed. Setting `allow_package_managers` or `allow_mcp_servers` to `true` will not help, since those flags open registries and MCP endpoints without giving `web_search` or `web_fetch` any hosts. The sites that the tools need have to be added to `allowed_hosts`, which opens them to the sandbox too.